**Does the plugin marketplace blocklist cover only Claude Code, or will it also stop someone from adding a blocked git repo as a marketplace on claude.ai?**

It can cover both. The blocklist is the managed-only key `blockedMarketplaces`, an array of marketplace source objects such as `{ "source": "github", "repo": "untrusted/plugins" }`. Claude Code checks it on marketplace add and on plugin install, update, refresh and auto-update.

If you set the key in the claude.ai admin console, claude.ai also applies it when anyone in your organization adds a plugin marketplace from a git repository on claude.ai. That additional enforcement is tied to setting the key in the admin console, so configure it there when you want claude.ai to honor the list.